**Q: Honestly, isn't Claude Code just a chatbot that happens to live in the terminal?**

It's fundamentally different from a chat window, because it combines four agentic concepts inside your terminal. The agentic loop has it gather context, act and verify results, repeating until the results are complete and verifiable. A managed context window holds the conversation, file contents and command outputs, and is compacted automatically at its limit. Tools, such as file reading and web search, let it execute code to advance a task. Configurable permissions set what it may do without asking you. Together these let Claude Code read your codebase, take action and verify its own work, while most AI assistants only take text in and return text.